A customer support manager is tired of retyping the same guidance about tone each time her team tags @Claude in their chat channel. She wants it to apply automatically.

What fits is custom instructions. The config-guide skill of the claude-tag-troubleshoot plugin (in Anthropic's claude-tag-plugins repository) describes them as free text appended to Claude's system prompt for sessions under a given agent, agent scope or profile. There are four places to set them: the org-level agent, a workspace agent scope, a channel agent scope, or an identity profile, where the text is called an instructions addendum. Since her guidance concerns one team's channel, it belongs on that channel's agent scope, and sessions under that scope then have the text appended to the system prompt. Conventions meant for the whole company would go on the org-level agent instead.